**Q: A teammate calls shortening our prompt and restructuring our agent "pure plumbing" with no effect on Claude's behavior. True?**

That description is off. On the Claude API, reducing input tokens, changing the agent loop and reducing output tokens belong to a group of latency levers called loop and output changes. What defines the group is that each change alters what the model sees or what it writes, and that is the risk you take on in exchange for speed.

The levers that aim to leave the model's abilities alone are a different set: prompt caching, streaming and thinking display. Absent some other priority, loop and output changes get tested after those settings and before tradeoffs like effort or model choice. Run every one against your eval, meaning your set of quality test cases, to see whether answers hold up.